The TikTok for Business MCP Server (MCP is the Model Context Protocol) exposes four core advertising functions as tools: campaign management, performance reporting, audience configuration and creative operations. Its listing in the Claude marketplace calls the tools "reliable, production-ready" and says that, through them, AI agents can manage, optimize and report on TikTok advertising using simple, structured instructions.